Blockchain data across 135+ chains can be queried from Claude through a marketplace plugin. According to the plugin's listing, a user can look through schemas to find data, run SQL against it, and build Explorer queries along with charts and dashboards. The plugin is called Allium, and its page in the Claude marketplace offers an "Add to Claude" link.